`caller_permission_mode` appears on Control blocks with `subtype` `remote_tool_call` in Anthropic's Compliance API remote session messages, which record a request the server sent to the user's computer about a tool call. It gives the permission mode that the server attached to that request, for example `default`, `plan` or `acceptEdits`. The value need not equal the session's own mode. For a session that bypasses permissions, it shows `auto` or a stricter mode. It is null when `approval_basis` is null because the server sent the request as the session wrote it.